**Q: I assume reg-gap-analysis produces a full gap report for any law I feed it, relevant or not?**

That isn't how the skill is written. In the ai-governance-legal plugin (anthropics/claude-for-legal), reg-gap-analysis tells Claude to stop when a regulation clearly doesn't apply and to say so directly, in this form: "Doesn't apply. Here's why: [reason]. No action needed." It names four grounds for that outcome: wrong jurisdiction, falling below a threshold, wrong sector, or being removed from scope by the builder/deployer distinction, which separates an entity that develops or provides an AI system from one that deploys or uses it. The skill states its principle as "Scope first; don't gap-analyze a law that doesn't apply."